Problem statements, use cases and recommendations are the types of output that an MCP Interest Group declares when it writes its charter, alongside the topic areas it plans to discuss. Interest Groups in the Model Context Protocol community exist for discussion and knowledge-sharing rather than for shipping code or SEPs. Both the topics and the output types go into the In Scope list of the charter's Scope section, following the template in SEP-2149 (MCP Group Governance and Charter Template, created 2025-01-15, Final status).